**Q: Our data science team does everything in Domino Data Lab. Is there anything for Claude that covers the platform, or only bits of it?**

There is a plugin for it. The Claude marketplace lists one named Domino Data Lab, at claude.com/marketplace/plugins/dominodatalab, aimed at data science teams. Its listing describes it as offering full Domino Data Lab platform support and names seven areas: workspaces, jobs, model deployment, experiment tracking, GenAI tracing, Spark/Ray/Dask, and app deployment. By that description, it spans running jobs and tracking experiments, working with the Spark, Ray and Dask distributed computing frameworks, and deploying models and apps. The marketplace page carries an "Add to Claude" button.